Planning a per-job ceiling of twelve dollars and fifty cents, the developer of a meal-planning service types `"12.50"` into the spending limit for an agent session and intends to attach limits to older sessions later.

Both plans need changing on Claude Managed Agents (beta). The session budget field `max_list_cost.amount` takes a whole number of US cents written as a string. `"125"` means $1.25 USD, so the correct value here is `"1250"`. The field is `maxListCost.amount` in Java and PHP, and `MaxListCost.Amount` in C# and Go.

Timing matters as well. Set the budget when you create the session, because a session created without one cannot be given one afterward. An existing cap can be changed or removed, but removal is one-way: once a session's cap is gone, no new cap can be set on it.